**Serious adverse event (SAE) in the clinical-trial-protocol skill**

The clinical-trial-protocol skill in Anthropic's healthcare plugin defines a serious adverse event per 21 CFR 312.32 for drugs or 21 CFR 812.3(s) for devices. An event is serious if it meets any one of six criteria: death, life-threatening, hospitalization (new or prolonged), persistent or significant disability, congenital anomaly or birth defect, or an important medical event requiring intervention. Three kinds of admission or procedure are excluded: planned protocol hospitalizations, elective procedures and social admissions.